The install scope check is a step in the cold-start-interview skill of the corporate-legal plugin, from Anthropic's claude-for-legal repository. If the working directory is inside a project rather than the user's home directory, Claude is told to warn once that the plugin may be project-scoped and so can read only files in that directory. The user must then confirm a choice: continue with project scope and move files into that folder, or pause to reinstall user-scoped as QUICKSTART.md describes. In the home directory the check is skipped silently.